**Q: Am I right that single-agent-loop-kit expects the leftover downsides of a subagent-as-tool to be written down somewhere rather than just accepted?**

Yes. Step 4 of the skill in Anthropic's single-agent-loop-kit says to write the problems that calling a subagent as a tool does not fix into `PLAN.md`, so they are revisited, "for example at the next model upgrade."

Four problems go on that list. The subagent still has its own prompt, owner and evals. Each call still returns a summary, which loses detail. Each call is a nested model loop, which adds latency. Finally, the structured result is usually larger than the summary it replaces, and the main agent reads all of it. The model upgrade is given as one example of when to look again, not as the only occasion.